**Q: Will the package listener in the Claude Agent SDK email agent demo fire on everything Amazon sends me? That's a lot of promo mail.**

It won't, because the Package Tracking Watcher (a TypeScript listener for the `email_received` event) needs two conditions to hold together. Both `from` and `subject` are lowercased first:

```typescript
const isPackageEmail =
  from.includes("amazon.com") ||
  from.includes("fedex.com") ||
  from.includes("ups.com") ||
  from.includes("usps.com");

const hasTrackingKeywords =
  subject.includes("shipped") ||
  subject.includes("delivered") ||
  subject.includes("out for delivery") ||
  subject.includes("tracking");

if (!isPackageEmail || !hasTrackingKeywords) return;
```

An Amazon promotion with none of those four subject phrases is ignored. The reverse also applies: a "Your order has shipped" email from a sender outside those four domains produces no alert.